Ingrid's company runs a Python back-office agent and a TypeScript web agent. To keep things simple she plans to point both at one Postgres table of conversation history, assuming the two example adapters write the same layout.

They don't. Both SDKs have a Postgres reference adapter for `SessionStore`, the protocol for mirroring session transcripts to a backend, and the schemas differ in three ways. The Claude Agent SDK for Python's `PostgresSessionStore` uses the table `claude_session_store`, while the TypeScript SDK's adapter defaults to `claude_session_entries`. Python marks the main transcript with `''` in the subpath column, and TypeScript uses `NULL`. Python stores time as epoch milliseconds in `mtime`, where TypeScript stores `created_at TIMESTAMPTZ`.

Sharing one table across the two SDKs requires aligning on a single schema first. The Python adapter is reference code that Ingrid copies into her project, and it is not maintained as production code.